# Worked example: a lost laptop and an office move

An administrator handles two tasks in one afternoon using the Claude API's beta Organization endpoints. A developer has lost a laptop, and the company has closed one of its offices.

The developer is staying with the team, so Remove User (`DELETE /v1/organizations/users/{user_id}`), which takes a member out of the organization, is the wrong call. Update User (`POST /v1/organizations/users/{user_id}`) does not fit either, since its job is to change a member's organization role. The administrator chooses Sign Out User:

```
POST /v1/organizations/users/{user_id}/sign_out
```

The developer remains a member but is signed out of Claude everywhere. Sign-in sessions end and trusted devices are removed wherever that person uses Claude, which covers any other organizations and individual plans they have, so the administrator tells them in advance. Because the call also ends the OAuth tokens issued to the developer for this organization, Claude Code and similar apps must sign in again.

For the closed office, the administrator wants its address range off the organization's IP allowlist. Replace IP Allowlist is the endpoint for that:

```
POST /v1/organizations/ip_allowlist
```

This request substitutes a new list for the old one in a single atomic write, and ranges left out of the request are removed. The administrator therefore sends every range that should stay and omits only the closed office's range. Enforcement is the same afterward as before, because Replace IP Allowlist does not turn it on or off.